`promptfoo eval` is the command that runs the evaluation in lesson 5 of Anthropic's prompt evaluations course, "Promptfoo for evals: an introduction". The lesson lives in the folder prompt_evaluations/05_prompt_foo_code_graded_animals of the anthropics/courses GitHub repository. Its README puts one step ahead of the command: the ANTHROPIC_API_KEY environment variable has to be set first. With that variable in place, the next instruction is to run:

```
promptfoo eval
```